A tabletop-campaign builder keeps a short allowlist of models for its "import lore from a link" button. The list predates the team's interest in the Fable and Mythos families, so the button is grayed out whenever one of them is selected.

The button relies on the web fetch tool, which lets Claude retrieve full content from webpages and PDFs, and both families support it. The Fable models are `claude-fable-5-2`, `claude-fable-5-1` and `claude-fable-5`. The Mythos models are `claude-mythos-5-2`, `claude-mythos-5-1`, `claude-mythos-5` and `claude-mythos-preview`. All seven can join the allowlist, using the same Python SDK tool entry on the Messages API:

```python
tools=[{"type": "web_fetch_20260318", "name": "web_fetch"}]
```

Claude Mythos Preview has a platform condition: for that model, web fetch is available on the Claude API and Microsoft Foundry.